**Q: I've used plenty of research tools over the years and always look for the disclaimer first. Does the Vanguard Advisor Tools page in the Claude marketplace say anything about whether its output counts as investment advice?**

It does. The listing for Vanguard Advisor Tools carries this statement: "Third-party tools are provided for informational purposes only and do not constitute investment advice."

The connector brings Vanguard's model portfolio data into Claude, including expense ratios, asset class, start date and portfolio characteristics, and the listing presents it as a way for advisors to research and compare solutions. The disclaimer sits alongside that description, directly after the note that the connector is read-only and exposes only publicly available US model data.